**Prompt cache read pricing on Claude Fable 5.1 and Claude Mythos 5.1**

A prompt cache read, meaning input tokens served from the prompt cache, has a price that depends on the model. On Claude Fable 5.1 and Claude Mythos 5.1 it costs $0.25 USD per million tokens, which is 0.025x the base input price. When these two models launched on September 1, 2026, the comparable multiplier on other models was 0.1x. The cut applies to reads only: cache write pricing is unchanged on both models.